Which server-managed settings need approval in Claude Code changed in release 2.1.260. Approval remained required for hooks, for shell-command and sandbox settings, and for unsafe `env` settings. The item that stopped bringing up the security approval dialog was a managed CLAUDE.md, which is set through `claudeMd`.